At a veterinary clinic, the receptionist's scheduling assistant answers quickly during busy hours, but the first question after lunch drags. The developer already caches the long instructions on the Claude API and is puzzled that the delay appears only after a lull.

When the slow request is the first one after a quiet spell, prompt caching offers three levers: pre-warming the cache ahead of the real request, a longer cache duration, and keep-alives that hold the cache warm through the gap. They fit the clinic because its traffic comes in bursts and its cached prefix, the unchanged opening of the prompt, is long.

All three are billed, so the developer should price them before choosing. A workload with steady traffic gains nothing from them, and neither does one with a short prefix. The clinic's developer times the current setup beside the change to confirm that the wait fell.